The owner of an online ceramics shop keeps seeing the same blunt message appear when a payment fails or an address field is left empty. She has no writer on staff and does not know how to word the short notices that shoppers see when something goes wrong while they pay.

This kind of text is called microcopy, the small pieces of wording inside an interface, and writing it is part of UX writing. The Design plugin for Claude, listed in the Claude Marketplace, names UX writing as one of its uses. Its listing offers an example prompt that fits her case closely: "Write microcopy for our checkout flow error states". Error states are the moments when the checkout has to report a problem. She can add the plugin through the listing's "Add to Claude" link and begin with that prompt.